`ZoomS2SAuth`, the Server-to-Server OAuth example class in the Zoom plugin's authentication-flows guide, handles two kinds of failure in Node.js. A failed token request throws an error built from the response's `error` and `reason` fields:

```javascript
throw new Error(`Token error: ${err.error} - ${err.reason}`);
```

A failed API call throws an error containing the HTTP status and the error body:

```javascript
throw new Error(`Zoom API ${response.status}: ${JSON.stringify(err)}`);
```

The Python version relies on `raise_for_status()` from the `requests` library instead.